**Pull request review and repository monitoring with the HIPAA configuration applied**

Pull request reviews on GitHub and managed monitoring of repositories are two services a team loses access to when its Claude Enterprise organization applies the HIPAA configuration, the setting that extends Anthropic's Business Associate Agreement (BAA) to local Claude Code and Cowork sessions. An Owner cannot switch either one on while the configuration is in place. The pull request feature is Claude Code Review, and the repository monitoring service is Claude Security.